**Two laptops, two sign-in habits, one script**

A married couple builds a dog-grooming appointment app together. One of them exports an environment variable in the shell, and the other signed in with `ant auth login`. Their Claude Managed Agents prototype has a key typed into the file, which each keeps overwriting.

The Python SDK handles both habits when the client is constructed with no arguments:

```python
import anthropic

client = anthropic.Anthropic()
```

This default form resolves credentials from the environment: `ANTHROPIC_API_KEY`, or `ANTHROPIC_AUTH_TOKEN`, or a profile created by `ant auth login`. It is the preferred choice for local development, and the hardcoded key can be deleted.

An explicit form also exists:

```python
client = anthropic.Anthropic(api_key="your-api-key")
```

It is meant only for cases where a specific key must be injected, which does not describe two developers testing on their own machines.